**Which tools does the Mojo — Pocket Capture connector expose, and how many?**

The Mojo — Pocket Capture connector in the Claude marketplace provides 16 tools: `capture_point_stats`, `capture_velocity`, `create_draft`, `data_quality`, `get_creation_contract`, `get_draft`, `get_lead`, `list_capture_points`, `list_drafts`, `list_forms`, `list_tasks`, `plan_for_goal`, `search_leads`, `setup_health`, `unused_capabilities` and `who_to_follow_up`. The listing says every tool that touches data is read-only, and that the connector's proposals for new forms and capture points arrive in Pocket Capture as drafts that the user reviews and approves before anything goes live.